Finding out which version of the standalone proxy in Anthropic's Sandbox Runtime (srt) is installed opens no descriptor, binds nothing and checks no other flag. The proxy writes the single stdout line `srt-proxy <version>` and exits with code 0, wherever on the command line the request was placed. The flag that does this is `--version`:

```sh
srt-proxy --version
```

Asking through `srt proxy --version` gets a reply from `srt` instead, which consists of only the version.